The shared library in Anthropic's Agent SDK workshop repository (anthropics/agent-sdk-workshop) can grow in two ways: it can take new tools, and it can take new sub-agents. A developer who needs a tool that the library lacks begins with the recipe `extend/add-a-tool.md`. When the missing piece is a sub-agent instead, the recipe to open is `extend/add-a-subagent.md`.